Too early, too late and already used are all grounds for refusing an agent's JWT from Claude Managed Agents. The first two come from comparing the clock with `nbf` and `exp`, since the present moment has to lie between them. The third comes from remembering accepted `jti` values. Servers that also look at the signing time in `iat` should tolerate a few seconds of skew. Together these are the time and replay checks for workload authorization grants, in beta and available by request.